**If Claude tells me in Slack what our sponsorship policy is, how do I know it's right before I reply to the vendor?**

Ask Claude Tag for the doc in the same message as the question:

```text
@Claude a vendor asked us to sponsor their conference. What's our sponsorship policy, and which doc says so?
```

Asking which doc says so keeps the answer checkable, since you can open what Claude read and compare it with the reply. This works when the policy is written in your team's connected docs and the channel has a knowledge and docs connection such as Google Drive, Notion or Confluence. The same closing question suits other policy topics, such as logo approval or ownership of customer stories.